The memory-store probe is a one-off test for evals whose score depends on a store that a Claude agent writes to. It writes a value, then reads that value back through the same path the eval uses. A successful round trip proves that the mechanism takes effect end-to-end. In `/claude-api hillclimb`, the workflow for improving a Claude-powered app against a fixed eval, no score is trusted until this probe has passed, and it runs before round 1.